The `analytics-demo` skill guides a demo of Analytics Agent, Atlan's plugin in the Claude marketplace, using sample data, metrics and dashboards. It is used in three situations: when someone wants to try or learn Analytics Agent, when a demo needs to be resumed, and when a paused sample has to be recovered after a setup error.